"Is a warning enough to stop us?" a release coordinator asks her team every week, and the answer changes with where the code is headed. She wants the rules written into the team's Claude Code plugin command.

The `run-checks.md` example in the command-development skill of the plugin-dev plugin (anthropics/claude-plugins-official) sets a different pass standard for each environment and ends by requesting a verdict:

```markdown
Analyze results based on environment requirements:

**Production:** All checks must pass with zero critical issues
**Staging:** No critical issues, warnings acceptable
**Development:** Focus on blocking issues only

Report status and recommend proceed/block decision.
```

Production is the strictest: every check has to pass, with zero critical issues. Staging also rules out critical issues but accepts warnings. Development concentrates only on blocking issues. The last line asks Claude to report status and recommend whether to proceed or block.